**`--completion` in the MCP Inspector CLI**

`--completion` prints a shell completion script for the `mcp-inspector` binary and then exits without connecting to any server. It accepts one of three values: `bash`, `zsh` or `fish`. The script should be regenerated after upgrading the MCP Inspector so that it picks up new flags. This command loads the script into a running bash session:

```bash
source <(mcp-inspector --cli --completion bash)
```